**How many members fit on one page**

A single page of organization members from the Claude API holds up to 20 users unless the caller asks for another size, and the size can be set anywhere from 1 to 1000. An organization with more than 1000 members therefore needs several requests to be listed in full. The page size is chosen through the `limit` query parameter of `GET /v1/organizations/users`, the beta List Users endpoint.